# Worked example: checking a tvOS settings screen with Claude Code Desktop

Priya maintains a tvOS app and wants to watch it run on an Apple TV simulator beside her Claude conversation. She uses the iOS Simulator pane in Claude Code Desktop, a macOS public beta for Pro, Max, Ultra, Team, and Enterprise plans (excluding Enterprise organizations with a HIPAA configuration enabled, and third-party providers). Despite its name, the pane also handles tvOS apps on Apple TV and visionOS apps on Apple Vision Pro.

Her first attempt shows an error that ends in `isn’t supported. Use an iPhone or iPad simulator instead.` These two device families need Claude Desktop v18.35363.0 or later, so she opens **Claude > Check for Updates…** and restarts the app.

Next she confirms that the tvOS simulator runtime is installed; it wasn't, so she downloads it from Xcode's Components settings. A visionOS project would need the visionOS runtime from the same place. She already has an Apple TV simulator, so she names it in her prompt:

```text
Build the app, run it on the Apple TV simulator, and check the settings screen.
```

The pane's own controls could also have switched to that simulator, and they let her save screenshots and recordings of it or detach it.

To explore by hand, she clicks the buttons on the remote drawn next to the TV screen. For the keyboard, she clicks the TV screen first; then the arrow keys move, **Return** selects, and **Esc** goes back. In the search box, she selects the text field and types.

Her app also responds to swipe and long-press gestures. Those she saves for a physical Apple TV, which is what testing them requires.